The FINALIZE BRIEF of `/math-proof:siege` (math-proof Claude Code plugin) has a fallback for raised goals. It applies when the claims ledger's newest [GOAL] line is not PROVED, or is PROVED but not certified by two [AUDIT] lines and its proof does not survive the verify report and repairs, and the ledger holds, in force, a PROVED [GOAL] line for a different claim. That proved goal, the most recent if several, becomes the document's theorem, not a lesser result. The raised goal follows as attempted, not as a gap in the main claim. The Status section identifies the main claim and says the raised goal was not reached.